Anthropic's Education Report "How people check Claude's work" lists new practices that Claude Academy participants adopted after missing an error Claude had made. One was requiring Claude to quote its source text first, before offering a recommendation or analysis. Another was placing approval gates at every step of a multi-step task rather than reviewing only at the end. A third was running multiple AI agents at once, with one producing the work and the others checking different parts of it.